**Sharing technical answers among bidders**

To treat bidders fairly and to keep scope from drifting unnoticed, a quote request names a contact for technical questions and tells suppliers that any answer given to one of them goes to everyone. Alongside this, the request sets a deadline and says who receives the bid and by what means. These three items make up the response schedule in `bid-comparability.md`, a reference of the supplier-quote-request skill in the Claude for Manufacturing plugin.